The Data plugin for Claude can be connected to a user's data warehouse. Its marketplace listing names Snowflake, Databricks and BigQuery, and it adds that any SQL-compatible database can be connected too. Once the connection is in place, the listing says, Claude queries the warehouse directly, explores its schemas (the structure of its tables and columns) and iterates on analyses end-to-end.